To tell Anthropic's product-management plugin which sprint to plan, a user gives either a sprint name or a date range after the command. That expectation comes from the argument hint "[sprint name or date range]", declared in the skill file within the anthropics/knowledge-work-plugins repository. The command taking that argument is the sprint-planning skill, whose invocation is written as follows:

```
/sprint-planning $ARGUMENTS
```